Take a request whose input fits in the context window but whose input plus `max_tokens` (Java and PHP: `maxTokens`; C# and Go: `MaxTokens`) is larger than the window. Claude Opus 5.6 accepts it, so migrated code should handle the `model_context_window_exceeded` stop reason. Claude Opus 4.1 answers the same situation with a 400 error when the request lacks the beta header `model-context-window-exceeded-2025-08-26`.